**My environment variables are missing when I start a Code session on "This computer" in Claude Desktop. Were they deleted?**

They were moved. Claude Desktop v2.31226.0 (2026-10-08) changed Code environment variables to live on your saved environments. After that change, "This computer" started clean, and existing machine-wide variables were copied into the environments created for you.

To get those variables, start the session from one of the saved environments that received the copies. The same release made the session's Environment card show the saved environment you started from, so that card tells you which environment a running session came from.